A business development analyst at a small biotech has pages of research findings about drugs that compete with her company's lead candidate, and her director wants one document he can read from start to finish. The asset-comps skill, in Anthropic's GitHub repository anthropics/life-sciences, handles this step in Phase 3, Synthesis, described in `references/03-synthesis.md`. The phase runs when this condition holds:

```
current_phase == "synthesis"
```

Its job is to turn research findings into a well-organized competitive map. The map opens with what the landscape means for the subject asset, which is the drug being assessed, and sets the main rivals against it. Everything after that opening is a reference document, dense with facts and written to be read through. Her director gets the implications first and the supporting detail afterward.